**Q: While editing a skill in claude-for-legal I wanted to write "run `/triage`" because it reads better than the full name. Any harm in that?**

Yes: the user would type it and nothing would happen. The CLAUDE.md of anthropics/claude-for-legal requires skill names in prose to be canonical. When a `SKILL.md` tells the user to run `/foo`, `foo` has to be the real directory name under `skills/<foo>/`. Its own example is `/triage` written for `/use-case-triage`, which looks right on the page but is a dead command. The rule singles out the `customize` and `cold-start-interview` skills especially. Two kinds of reference are fine: Claude Code built-ins such as `/mcp` and `/plugin`, and skills in other plugins written as `/<other-plugin>:<skill>`.